**Allowing edits to a directory name at any depth in Claude Code**

To pre-approve edits in every `src` directory, nested ones included, `Edit(src/**)` falls short, because as an allow rule it covers only `<cwd>/src`. `Edit(/src/**)` and `Edit(src/components/**)` stay at their anchored location in every rule type, so they don't reach nested copies either. Putting `**/` in front of the directory name gives a pattern that Claude Code matches at any depth in allow, ask and deny rules alike: `Edit(**/src/**)`.

```json
{
  "permissions": {
    "allow": [
      "Edit(**/src/**)"
    ]
  }
}
```